**Repeating tool calls until Claude answers, in Python**

To let Claude use as many tools as a question needs, Python code for the Claude API can wrap each call in `while True:`. Every pass sends the history with a `chat` helper, appends the reply, exits if no tool was requested, and otherwise runs the tools and appends their results. The updated `messages` list is returned after the loop.

```python
def run_conversation(messages):
    while True:
        response = chat(messages)
        add_assistant_message(messages, response)
        # Pseudo code
        if response isn't asking for a tool:
            break
        tool_result_blocks = run_tools(response)
        add_user_message(messages, tool_result_blocks)
    return messages
```

Claude Academy's "Building with the Claude API" course names this function `run_conversation` and writes its exit condition as pseudo code.